**`plugin_ids_removed` in the Compliance API**

`plugin_ids_removed` is an optional string array on the `ccr_agent_proxy_profile_updated` activity returned by `GET /v1/compliance/activities`. It lists the plugins that an update removed from a Claude Code agent proxy profile. Its ordering, cap and empty cases match those of its counterpart `plugin_ids_added`: the IDs are sorted, and no more than 100 entries appear. The array is empty when no plugin was removed, and it may also be empty for an organization that uses customer-managed encryption keys, or if that is not known. The boolean `plugin_ids_incomplete` indicates when the list may omit changed plugins.